# The project-artifact plugin: what it builds and where it lives

Some projects cannot be summarized in a single update. A migration, a launch or a research effort usually has several workstreams, meaning parallel or sequential lines of work that are tracked over time. The project-artifact plugin, kept under `plugins/project-artifact` in Anthropic's claude-plugins-official GitHub repository, is made for such projects. It generates and publishes a living status page for them.

## Structure of the page

The page is one self-contained HTML file organized into tabs. Three elements form its core:

- an overview of the project together with its success criteria,
- the workstream sequence,
- a "Next steps" strip, which is always visible.

Background, plan, risks and FAQ tabs are conditional. In the words of the plugin's README, they appear "when they earn their place".

## Publication

To put the HTML file online, the plugin uses the `Artifact` tool that is built into Claude Code. The result is a page at an address of the form `claude.ai/code/artifact/...`. A newly published page is private to the user, and teammates can see it once the user shares it from the claude.ai viewer.

## Two places for project data

The published page is not the only record of the project. The plugin also stores per-project state on the user's own machine, in the plugin's data directory. That state consists of the config and the latest render of the page. The published artifact plays a different role: it is the shareable copy, the one intended for teammates.